**`TryPick*` suffixes on `BetaContentBlock`, A to Z**

`TryPick` followed by a variant name forms a narrowing method on `BetaContentBlock`, the union for beta Claude API response blocks in the Anthropic C# SDK. The 18 variant names, sorted alphabetically, are `AdvisorToolResult`, `BashCodeExecutionToolResult`, `CodeExecutionToolResult`, `Compaction`, `ContainerUpload`, `Fallback`, `McpToolListing`, `McpToolResult`, `McpToolUse`, `RedactedThinking`, `ServerToolUse`, `Text`, `TextEditorCodeExecutionToolResult`, `Thinking`, `ToolSearchToolResult`, `ToolUse`, `WebFetchToolResult` and `WebSearchToolResult`. The variant `ToolUse`, for example, produces this call:

```csharp
if (block.TryPickToolUse(out BetaToolUseBlock? tu)) { /* narrowed */ }
```